**Q: I've got several MCP servers hooked up to my TypeScript Agent SDK app, and their instructions are eating more context than I expected. Can I see which server is responsible?**

Yes, on Agent SDK v0.3.304 or later. The `getContextUsage()` response has an `mcpInstructions` field with one `{ serverName, tokens }` entry for each connected MCP server that supplies instructions. If none does, it is an empty array.

```typescript
// q is the Query object that query() returned
const usage = await q.getContextUsage();
for (const entry of usage.mcpInstructions ?? []) {
  console.log(entry.serverName, entry.tokens);
}
```

The per-server `tokens` values are estimates, and they add up to the `tokens` of the `mcp_instructions` row in `categories`. Each `serverName` equals the `name` that `mcpServerStatus()` reports for that server.